The product manager of an online fitness studio wants members to enter a live class straight from the studio's web app, with a roster that updates itself and a highlight on whoever is talking. He needs to know whether this is a recognised kind of Zoom integration before briefing engineers.

It is. The guide "Retrieve Meeting Details and Subscribe to Events", part of the partner-built Zoom plugin in anthropics/knowledge-work-plugins, recommends Pattern 3 (REST API + Meeting SDK events) in four situations: building a custom meeting UI with real-time updates, tracking participants during the meeting, letting a user join a meeting from your web app, and updating UI state in real time, such as the active speaker or video on/off. The Meeting SDK runs client-side in the browser and receives events for the joined meeting, which is why it suits interface work like his.